`user.custom_tool_result` is the event that returns a custom tool's output to a Claude Managed Agents session. It is sent with `client.beta.sessions.events.send` in the Anthropic Python SDK's beta surface. The `custom_tool_use_id` field holds the ID of the `agent.custom_tool_use` event being answered, and `content` holds a text block, here the result serialized with `json.dumps`.

```python
import json

client.beta.sessions.events.send(
    session_id=session.id,
    events=[
        {
            "type": "user.custom_tool_result",
            "custom_tool_use_id": event_id,
            "content": [{"type": "text", "text": json.dumps(result)}],
        }
    ],
)
```